**Getting the rest of a long Claude response**

A developer asks Claude for a very long document through the Claude API, and the output stops at its length limit halfway through a sentence. What the developer wants is the remainder of that document, not a fresh one. The solution is to let the response pause, receive a resumption token from the API, and finish the turn in a later request that carries the token. One assistant turn then covers more than one request. The beta feature that provides this is called Resumable Messages.